**Briefing: Zoom Virtual Agent Failures That Start With Settings**

*Where the guidance lives.* "Common Drift and Breaks" is a troubleshooting page in the virtual-agent skill of the Zoom plugin, which sits at `partner-built/zoom-plugin` in Anthropic's knowledge-work-plugins GitHub repository. Five Zoom Virtual Agent problems appear on it: SDK not ready, campaign configured but not showing, subdomain/login failures, inconsistent script tag loading, and deprecated URL command usage. This briefing covers the two entries that send the developer to configuration, namely the missing campaign and the failed login.

*A campaign exists but does not appear.* The guide lists two checks:

- When the integration uses an Android or iOS WebView, a browser view embedded in a native app, confirm that campaign targeting includes mobile.
- Validate the network responses from the style/config API.

The targeting check is tied to the WebView case. The check on network responses carries no such condition.

*Login fails.* The symptom that the guide describes is a login that fails because of a subdomain connection issue. Its fix is to verify two things, the subdomain allowlist and the environment settings, both in Virtual Agent preferences.

*How the two entries differ.* The campaign entry offers checks and names no single cause, so the developer inspects targeting and API responses to learn what went wrong. The login entry gives a symptom and a fix, and it points to one location, the Virtual Agent preferences.